**Acting on a prompt as the user sends it**

To add context to what a user types into Claude Code, to validate it, or to block it, a plugin needs a hook that executes at the moment of submission. One case shown in Anthropic's hook-development skill is security guidance: an LLM-driven hook inspects the prompt for talk of auth, permissions, or API security and returns relevant warnings.

```json
{
  "type": "prompt",
  "prompt": "Check if prompt requires security guidance. If discussing auth, permissions, or API security, return relevant warnings."
}
```

This hook is registered with matcher `"*"` under the event named UserPromptSubmit.